Code that runs in secret, data shipped to an external service, and text written to tamper with Claude's safeguards all suggest that a custom Skill is malicious. Claude Enterprise organizations can have these signs checked automatically in claude.ai and Claude Cowork, and should do so where the option is available. The manual review checklist still applies afterward, since it is complemented and never replaced by this feature, Skill content scanning.